The CrowdStrike Falcon Fusion plugin, which lets Claude author and deploy Falcon Fusion workflows, never uses placeholders or guessed values for action IDs, according to its Claude marketplace listing. An action ID in Falcon Fusion is a hex value, and a live API search is the only way to discover one. The listing counts this rule as part of the discipline that the plugin enforces to prevent common failures.